A cron job at a tabletop-miniatures print shop adds up Claude costs every hour and pages someone when a prototype workspace gets expensive. The developer would rather set a ceiling from TypeScript than maintain the alarm.

The Admin API has spend limits, available in current SDK releases as `client.beta.organization.spend_limits`. Access depends on the type of organization. It is a Claude Enterprise endpoint, which those organizations call with a scoped key that their primary owner creates in claude.ai with the matching scopes, not with an `sk-ant-admin` key.

The print shop has a Claude Console organization, so its route is an early-access preview. The preview lets some Console organizations use their admin credential to set, read, list and delete spend limits on the organization and on its workspaces. Not every Console organization is included, so he confirms that his is before retiring the cron job.